A Claude API reply obtained through the Anthropic Python SDK comes back as a Pydantic model, and sometimes you need it in a simpler form. The SDK puts two conversion helpers on the message returned by `client.messages.create(...)`. For a plain dict, call `message.to_dict()`. If JSON is what you want, serialize the model with `message.to_json()`.

```python
message = client.messages.create(...)
as_dict = message.to_dict()
as_json = message.to_json()
```